The `config-guide` skill, part of the claude-tag-troubleshoot plugin in Anthropic's claude-tag-plugins GitHub repository, is a reference for configuring @Claude, the agent that responds when tagged in a connected chat surface. On GitHub repositories, the skill explains that access is controlled by two separate settings and warns that they are easy to confuse. One is repository permissions on an identity profile, which give a session the ability to use specific repos. The other is default source repos on an agent scope, which decide what is auto-cloned into new sessions.